Subtitles for a video-course platform pass through a strict parser that counts characters per line. Having heard that Claude's output is marked as AI-generated, the developer starts writing a filter to strip invisible symbols before the parser runs, and pads the token estimates to make room for the mark.

Neither precaution is needed for this purpose. Anthropic's text watermark, which text from supported Claude models carries, adds no tokens to the output and inserts no hidden characters. The filter would find nothing from the watermark to remove, and the token estimates need no allowance for it.

Response handling can stay exactly as it was: the code that reads Claude's reply, splits it into subtitle lines, and counts characters requires no watermark-related change. The developer can drop both the filter and the padding from the plan.